The Design Partner Circle is the group of about 30 organizations with which Anthropic built the skills in the Claude for Nonprofits plugin, released October 26, 2026. Members range from small teams serving one US region to international organizations operating in dozens of countries. They work on education, economic mobility, health, humanitarian response, and more, and many are funders themselves. Fundraisers, operations leads, and chiefs of staff at many of them tried early versions on real work, and Anthropic updated the skills based on their feedback.